An events coordinator posts listings on a site whose layout seems different every few weeks. The outcome she wants never changes: the event is published. Her recorded steps go stale quickly, and her developer asks how to keep using them with Claude.

The Goal-oriented playback mode fits this case. Anthropic describes it in "Best practices for computer and browser use with Claude" (May 13, 2026) as one of three strictness levels for replaying a recorded demonstration, along with Strict and Adaptive. Claude is told to focus on the end result and to treat the recorded steps as hints rather than instructions. Anthropic calls this useful when the UI changes frequently but the goal stays the same.

For this mode Anthropic suggests having a model summarize the recorded demonstration, then passing that summary to the computer use model. The guidance applies to the Claude 4.6 family and Opus 4.7.